Why would a skill document a model that it almost never wants used? In the QuickDesign skill, the reason given is recognition: the agent should be able to tell when, rarely, Seedance 2.0 Image-to-Video is correct, and to record its reasoning. That is the stated purpose of the `seedance-2.0-i2v` card. For ordinary UGC (user-generated content) video work, the skill's universal default is the reference-to-video model, `seedance-2.0-r2v`, known as R2V.